Running a coding model at low effort saves money, and a second model's advice recovered a good deal of quality in one Anthropic measurement. On August 7, 2026, Claude Sonnet 5 at low effort, doing the work as executor, finished 23 points higher with an advisor model than without one. Keep two conditions attached to that number: it rests on two runs per pairing, and the advisor was wired in by a client-side loop instead of the advisor tool, under identical accounting with per-request metering of advisor tokens. The benchmark was DeepSWE, published by Datacurve in 2026 as arXiv:2607.07946.